While chatting with Claude Code in VS Code, Amara often has an unrelated file open, such as a long log or her own notes. That file keeps getting added to her messages, so she has taken to closing the tab before she types.

The Claude Code VS Code extension has a setting for this. Version 2.1.271 (September 14, 2026) added Attach Open File. When Amara turns it off, the open file is no longer added to her messages, and she can leave her tabs as they are.

Selected text is handled separately and is still attached with the setting off. Highlighting a function continues to send that selection along with her message, which is handy when she wants Claude to look at it. If she has text highlighted in the log, that text goes along too.